Every day, a developer at a travel company reads bug diagnoses in her monitoring tool and then moves to her AI coding tool to make the repair. She wishes the two were connected and wonders whether other users asked for the same thing.

Many of Sentry's customers did. Anthropic's case study says there was pull from the customer base of Sentry, the software monitoring platform: many customers were already using Claude Code for local and cloud-based development and wanted an experience that bridged Sentry's debugging capabilities with Claude's coding strengths.

That demand was one reason Sentry adopted Claude Managed Agents; another was the secure runtime, sandboxing and lifecycle management it provided. In the resulting workflow, Seer, Sentry's AI debugging agent, hands its root cause analysis to a Claude agent on Managed Agents, which writes the fix and opens a pull request.